**Our Slack workspace has far more channels than the Claude Tag API gives back. Where are the rest?**

List Slack Channels in the Claude Tag API isn't a directory of your workspace. Its results hold only the channels that are set up in Claude Tag, and all other channels are absent. A smaller count than you see in Slack is expected whenever some channels were never set up.

An audit that loops over these lists therefore inspects only part of such a workspace. The unlisted channels store no settings and follow their workspace, so call List Slack Workspaces with `include_inherited` set to `true` as well. This applies to the beta API, which is limited to Claude Enterprise organizations.